**Claude Code GitHub Action: lowering cost with clearer context**

The Claude Code GitHub Action spends GitHub Actions minutes and API tokens on every run, and giving Claude clearer context reduces both. Three habits help. Make each `@claude` request specific, so that Claude finishes in fewer turns. Set up issue templates, so that the context arrives up front. Keep `CLAUDE.md`, the file in the repository root that holds project standards such as code style and review criteria, concise, because Claude reads it on every run.